**`desktopHome` in Claude Desktop**

`desktopHome` is the MDM key name, used in plist or registry deployment, for the Claude Desktop managed setting called Desktop home. Claude Desktop v2.31226.0 introduced it on 2026-10-08 as an enum with two values, `standard` and `off`. For local-file or bootstrap remote configuration, the key keeps its name and sits inside the `chatSurface` object:

```json
{
  "chatSurface": {
    "desktopHome": "<standard|off>"
  }
}
```